Two values are mandatory when Python code writes a Claude IP allowlist with `update()`: the full set of ranges and the version of the list that was read. Both come from a prior read in the Admin API (beta), which the Anthropic Python SDK exposes as `retrieve()`:

```python
client = anthropic.Anthropic()

allowlist = client.beta.organization.ip_allowlist.retrieve()

client.beta.organization.ip_allowlist.update(
    ip_ranges=allowlist.ip_ranges + ["2001:db8::/48"],
    ip_ranges_version=allowlist.ip_ranges_version,
)
```

Here the existing ranges are kept, one is added, and the version is sent back unchanged.